The functionality bar is one of eight intrinsic problems in the knockout check of the ip-legal `/clearance` skill, the first-pass trademark triage in Anthropic's claude-for-legal repository. According to the skill, it applies to design marks and trade dress. A feature counts as functional when it is essential to use or affects cost or quality, and Claude flags the bar when the proposal is a design mark whose feature performs a function.